**Q: Getting `resumption_token_unusable` after switching endpoints**

Turn paused on `/v1/messages`. Put the token in a Claude Message Batch. Failed. Aren't tokens portable?

**A:** You can't rely on that. For Resumable Messages (beta, header `resumption-2026-10-08`), the rule is to resume on whichever endpoint the turn paused on. Carrying a turn from `/v1/messages` to a Message Batch, or from a batch to `/v1/messages`, might fail with the `resumption_token_unusable` error you saw. For some turns the restriction is absolute: one that sets `fallbacks` or `speed` (`Fallbacks` and `Speed` in C# and Go) can't move to a batch. Record the endpoint next to each token you store, so turns that paused on `/v1/messages` resume there and turns that paused in a batch resume in a new batch.